Sofia does all her Claude chats in a browser tab at claude.ai. She designs jewelry in Blender, heard that Claude can rename and tidy objects in an open scene, and has been trying to make that happen from the tab without success.

The browser is the obstacle. The Blender connector, which gives Claude access to an open scene through Blender's Python API, does not work on claude.ai in the browser. It needs Blender running on the same machine as Claude, so it requires Claude Desktop. Sofia should use Claude Desktop on the computer where she runs Blender, browse connectors there, search for Blender and add it. She then installs the add-on in Blender from the Blender MCP Server page and starts the connection from Blender whenever she works.